**I'm new to bounties. Can anyone just start submitting to Anthropic's model safety one, or is there a signup?**

You have to apply and be accepted first. Anthropic reviews applications to its Model Safety Bug Bounty Program on a rolling basis. If yours is approved, the invitation arrives through HackerOne, the platform that runs the Program. Order matters for a newcomer: create a HackerOne account before you apply, so that Anthropic can invite you directly on the platform. Joining also requires signing a non-disclosure agreement, and you must use your @wearehackerone.com email alias to create a Claude Console account. Once accepted, you can submit reports of universal biological jailbreaks of the Constitutional Classifiers at any time.